**Q: So once the job-post-builder skill finishes setting up the DocuSign envelope, it fires the offer off to the candidate automatically, right?**

No. The DocuSign routing step of job-post-builder, a skill in Anthropic's Small Business plugin, has a hard rule: "The envelope is saved as a draft and never sent." Phase 6, the phase that routes the offer letter to DocuSign, does not advance past "Save as draft" until the user explicitly confirms two things: that they have reviewed the envelope and that they want it sent. The skill gives its reason plainly: an offer letter that reaches a candidate before the owner has read it is not recoverable.